**Where to save a skill so that VS Code finds it**

For VS Code with GitHub Copilot to pick up a new Agent Skill, the skill's folder and its `SKILL.md` file belong in the location that VS Code searches by default. Starting from the project root, a developer adding a dice-rolling skill creates a folder named `roll-dice` and saves the file at `.agents/skills/roll-dice/SKILL.md`. The parent directory in that path, `.agents/skills/`, is the default skills location for VS Code.